Some Claude API traffic has to be paid for by the developer even when a product otherwise bills its customers. That happens if the endpoint can't bill a customer (Claude Managed Agents and Message Batches can't), or if the customer's organization is ineligible for this kind of billing. The developer serves such requests by setting `bill_to` to `self` in the `billing_policy` body field, or by leaving that field out. These are the limits on customer-paid requests in Linked billing (beta).